At month end, the office manager of a tutoring agency faces forty families to bill and a long list of company card charges waiting to be entered. An accrual also needs recording as a journal entry. Keying each item one at a time would take most of a day.

With Meridian Connector for QuickBooks, a plugin on the Claude marketplace, Claude can handle all three jobs in QuickBooks Online. Its listing says it can create arbitrary QuickBooks transactions, and journal entries are among them. For volume work, it can bulk-create invoices or import credit card transactions. The manager can have Claude create the family invoices in bulk, import the card charges, and create the accrual entry, provided the agency's company is connected with read-write access rather than read-only.